**`@tool` and explicit schemas in the Claude Agent SDK**

The `@tool` decorator defines a custom tool in the Claude Agent SDK for Python. The developer declares the tool's schema explicitly instead of relying on type-hint introspection, so what is written is what the model sees, with no introspection surprises. Tools are bundled into an in-process MCP (Model Context Protocol) server with `create_sdk_mcp_server` and reach the agent via `ClaudeSDKClient`. Here `policy_server` is such a bundle, containing a `check_policy` tool:

```python
options = ClaudeAgentOptions(
    mcp_servers={"expense": policy_server},
    allowed_tools=["mcp__expense__check_policy"],
)
async with ClaudeSDKClient(options=options) as client:
    await client.query("Lunch with Acme, $47")
```